Responding to a Safety Case is the step that follows an investigation: the organization tells Anthropic what it found. A Safety Case is a case that Anthropic sends with a list of flagged messages. Through the Safety Cases API (beta, part of the Compliance API), the response is one request, and it is due within 7 calendar days of the Safety Case's `created_at`.